**Requesting a debate practice simulator from Claude**

A debate practice simulator is an interactive artifact in which a person defends a position against an opponent and gets feedback. The request to Claude has three parts. First, state the debate topic along with any arguments already encountered. Second, ask Claude to create an interactive simulator. Third, specify that the tool should give performance feedback after each round.